**Worked Example: Following Requests Through Linked Billing**

Linked billing, in beta since Anthropic's announcement of November 17, 2026, lets a product built on the Claude API bill usage to a customer's Claude Platform organization. Consider a hypothetical writing app and one customer, both paying Anthropic directly.

*Setup.* The app's builders create an OAuth app in the Claude Console, and the customer's admin approves the link. The customer then sets a monthly spend limit for this one product. That limit isn't exact, and Anthropic tracks progress toward it at list prices.

*Request A.* The customer asks the app to summarize a document, and the app calls `/v1/messages`. Because the customer directed this request, the app is allowed to charge it to the customer. The app chooses to do so and adds `billing_policy` to the request.

*Request B.* The builders run a test prompt of their own. The customer did not direct it, so the app may not bill the customer for it. The app picks the payer on every request, but the customer is an eligible payer only for requests that the customer directs.

*Request C.* The app marks another request as customer-paid, and this time it can't be billed to the customer. Anthropic refuses the request. It does not charge the app's organization as a substitute.

*Ending the link.* Later the customer stops using the app and unlinks, which a customer can do at any time.